**Q: Will the safe harbor thing show up in my estimate, or do I have to ask?**

It's meant to appear without a request. The tax-season-organizer skill in Anthropic's small-business plugin tells Claude to always note the safe harbor rule in its output. That rule sets how much total estimated payments must reach to avoid underpayment penalties: for the 2025 tax year, the lesser of 100% of prior-year tax liability (110% if prior-year AGI exceeded USD 150,000) or 90% of current-year tax liability. Since one of the two tests rests on last year's numbers, the skill says the user's accountant should confirm the prior-year tax figures.